If your organization is on Claude Platform on AWS, or on Claude Models on Google Cloud (Anthropic managed), check the inbox of whoever completed the organization's setup: that person is usually the one Anthropic emails when your own bucket fails a check in the Enterprise Frontier Safeguards beta. Outside those two platforms, the email about a failed check of customer-owned storage is usually addressed to the organization members who can manage encryption keys.